A garden-planning app has a Python helper that Claude calls through the Claude API integration to look up weather. Its developer, Hana, notices that the helper accepts a blank location without complaint and carries on. Her first idea is to return an empty result and hope nobody notices.

The helper is a tool function, a Python function executed when Claude decides it needs extra information, and the best practice for tool functions is to validate inputs. The function should check that required parameters aren't empty or invalid, and it should raise an error when they are. A date/time tool shows the pattern:

```python
if not date_format:
    raise ValueError("date_format cannot be empty")
```

Hana should test her location parameter the same way. Raising a clear error matters because Claude can see the message and might call the function again with corrected parameters.